**Is there a special event type for memory access?**

*Building a dashboard on the session event stream for self-hosted agents. What do memory reads and writes look like there, and is version history still kept?*

They look like any other tool use. In a self-hosted Claude Managed Agents (beta) session, the agent works on memories with its regular file tools, and those reads and writes appear in the event stream as ordinary tool events. Self-hosting changes who downloads and syncs the store (your worker does it instead of Anthropic's infrastructure), but the features around the store stay the same. Memory versions, redaction, and viewing or editing memories in the Claude Console all work as they do for cloud sessions.